Bundle credentials in the Claude Tag API (beta, for Claude Enterprise organizations) receive a fresh ID whenever someone replaces the secret in claude.ai. Requests that use the previous ID then return `404`, even though the credential hasn't been deleted. That includes a `DELETE` you resend after a failure. To locate the credential, list the Claude Tag Bundle's credentials and look for the entry whose name and hosts match the one you had.